**Q: Can the idea-generation skill find corporate-event stuff, like companies that were just spun off?**

Yes. The idea-generation skill in Anthropic's anthropics/financial-services repository handles these through its special situation screen, which covers five kinds of case. One is spin-offs in the last 12 months. Another is recent IPOs (initial public offerings) or SPACs (special purpose acquisition companies) with lockup expirations, a lockup being the period during which early holders cannot sell their shares. The screen also covers companies emerging from restructuring and companies with activist involvement. The fifth case is management changes, with the condition that they occur at underperforming companies.